**How to run the Zoom plugin's Virtual Agent Knowledge Base Sync Pipeline**

The partner-built Zoom plugin in anthropics/knowledge-work-plugins lays out a typical six-step flow for getting externally managed knowledge into a Zoom Virtual Agent knowledge base (KB) and keeping it current.

1. **Pick the sync mode.** One family of options is sitemap, link-discovery or manual URLs. The alternative is a custom API connector.
2. **Set up authorization.** Configure an S2S OAuth app and give it the required scopes.
3. **Extract and reshape.** Pull the content from the external source and transform it so that it matches the KB article schema.
4. **Write to the knowledge base.** Upsert the articles, tags and categories into the Virtual Agent knowledge base. An upsert inserts a record that is new and updates one that already exists.
5. **Clean up and watch.** Reconcile stale entries, and monitor for sync errors.
6. **Repeat.** Run the sync again on the release cadence.

Steps 1 and 2 prepare the connection, steps 3 and 4 move the content, and steps 5 and 6 maintain it after the initial load.

While working through these steps, the plugin's skill chain for this use case is followed in a fixed order: begin with the virtual-agent skill, continue with zoom-rest-api, and finish with zoom-oauth.